To join a Zoom meeting from a React Native app, a developer first gets the Zoom Meeting SDK object with `const zoom = useZoom();` and then awaits `zoom.joinMeeting({...})` with the meeting details. The `useZoom` function comes from the package `@zoom/meetingsdk-react-native`.

```tsx
import { useZoom } from '@zoom/meetingsdk-react-native';

const zoom = useZoom();

await zoom.joinMeeting({
  userName: 'participant-name',
  meetingNumber: '123456789',
  password: 'meeting-password',
  userType: 1,
});
```

This sequence is the "Join Meeting Pattern" example, which ships with the partner-built Zoom plugin for Claude, found on GitHub in anthropics/knowledge-work-plugins.